**From a request header to a per-tool setting**

An agent that drives a desktop or a browser through a computer use or browser use toolset gets a 400 error from Claude Sonnet 5.6 if its requests carry the older beta header for fine-grained tool streaming. On this model the choice is made tool by tool: add `eager_input_streaming: true` to whichever user-defined tools require it. The header to delete is `fine-grained-tool-streaming-2025-05-14`. This step applies to Messages API projects that are migrating from Claude Haiku 4.5, Claude Sonnet 4 or Claude Sonnet 4.5.